# Decision guide: which variable tells a wrapper who created a Claude Code session?

In a Claude Code self-hosted environment (public beta, Team and Enterprise plans), the runner sets variables in the wrapper script's environment that describe a session's origin. They deserve different levels of trust.

**The email decides whether a credential is issued.** Verify `CLAUDE_CODE_SESSION_ACCESS_TOKEN` and read the claim from the verified token. This variable holds the session JWT, prefixed `sk-ant-cc-`. Its `act` claim identifies the creator and includes an email when the creating surface recorded one. The wrapper sees only the spawn-time token, because refreshes travel over the child's stdin. Behind a self-hosted Agent Proxy, the variable instead holds a token that works only through the proxy, unless the runner registers directly.

**You want a label, such as a commit trailer.** `CCR_SESSION_ACCOUNT_EMAIL` is enough. The runner copies it from the token's `act.email` claim without verifying the signature, which is why it must not gate credentials. Treat it as personally identifiable information. It is unset when the token has no creator email, as in sessions created by your organization's service identity.

**You want to know where the session was started.** Read `CLAUDE_RUNNER_CLIENT_PLATFORM`, which requires Claude Code v2.1.229 or later. Example values are `web_claude_ai`, `desktop_app`, `ios`, `claude_code_cli`, and `scheduled_trigger`. Anthropic records it once at session creation, so the wrapper and every lifecycle hook see the same value. It serves adoption analytics and labelling only and is not an authorization signal. A session with no recorded or recognized surface leaves it unset.